`tls.crt`, as deployed on the install, decides which certificate authority (CA) you fingerprint when a Claude Enterprise MCP tunnel uses your own server certificate. Take the `ca.crt` of whichever CA signed that deployed file. It may be an older CA than the newest one you have, so picking the latest `ca.crt` by habit can give a fingerprint that doesn't belong to the install.